`headers`, in an MCP Registry `server.json`, belongs inside an individual `remotes` entry. It sits next to that entry's `type` (the transport) and `url` (the endpoint), and not at the top level of the file beside `name` and `version`. Its job is to tell Model Context Protocol (MCP) clients which HTTP headers to send to the remote server. The MCP Registry is in preview, and breaking changes may occur.

```json
{
  "$schema": "https://static.modelcontextprotocol.io/schemas/2025-12-11/server.schema.json",
  "name": "com.example/acme-analytics",
  "title": "ACME Analytics",
  "description": "Real-time business intelligence and reporting platform",
  "version": "2.0.0",
  "remotes": [
    {
      "type": "streamable-http",
      "url": "https://analytics.example.com/mcp",
      "headers": [
        {
          "name": "X-API-Key",
          "description": "API key for authentication",
          "isRequired": true,
          "isSecret": true
        }
      ]
    }
  ]
}
```